**Q: We run our TypeScript Claude Agent SDK app on Amazon Bedrock and want to split the custom system prompt into a cached static part and a per-request part. Any minimum version?**

Yes. Splitting a prompt at the dynamic boundary (the `SYSTEM_PROMPT_DYNAMIC_BOUNDARY` marker between the static and per-request text) requires Claude Code v2.1.334 or later anywhere outside the Claude API and Claude Platform on AWS. Amazon Bedrock falls in that group, and so does an LLM gateway.

The same minimum applies in a second situation: when pre-release capabilities are off, such as after you set `CLAUDE_CODE_DISABLE_EXPERIMENTAL_BETAS=1`.

The TypeScript Agent SDK bundles Claude Code v2.1.334 or later starting with v0.3.334, so upgrading `@anthropic-ai/claude-agent-sdk` to that release or a newer one meets the requirement.